**Reviewer's questions about the Binder Gauntlet back-tests**

The back-tests in `binder-gauntlet/backtests.md` (Anthropic's life-sciences repository) run known PD-L1 binders and presumed non-binders through a screen of ESMFold2, in two configurations, and Protenix, and also supply a developability reference. Everything reported is computed.

*How much data stands behind the screen results?*
Little. There are nine binders in four formats and thirteen negatives, with no error bars. Each antibody variable region (Fv) was tested in two orientations, and the pair counts as one observation. The negatives are presumed and were not assayed.

*Were the marketed drugs themselves tested?*
No. The single-chain Fv constructs were made by the guide and are not a marketed format. KN035 is the camelid-framework domain in PDB 5JDS, and the domain in marketed envafolimab may differ.

*Could the predictors have remembered the answers?*
Partly, perhaps. Each known binder has a public co-crystal structure with PD-L1, in the database on which structure predictors are trained. Atezolizumab, durvalumab and KN035 were missed regardless, but the successes may be flattered.

*Are the confident poses correct?*
That was not checked. A "recognised" binder is one for which a confident interface was output. The authors did not compare their avelumab, BMS-936559 or DBL2_02 predictions with PDB 5GRJ, 5GGT or 7XAD, and they note that a DockQ calculation would settle it.

*Is there a developability pass mark?*
There is none. According to the back-tests, no validated computational developability rule set exists for de novo miniproteins, and antibody rule sets such as the Therapeutic Antibody Profiler and clinical-stage assay panels are calibrated on IgGs and do not transfer to 6–13 kDa helical bundles. A public panel of small proteins with computed descriptor ranges is given instead. Part B of the `binder-gauntlet` skill (its Principle 4) computes the same descriptors for your designs and reports them alongside.